**New to Claude Managed Agents here. Is there some way to hand the agent a spreadsheet, or can it only work from what I type in messages?**

You can give it actual files, in two steps. Upload the file through the Files API, which gives you a file ID, and then mount that file in the session's sandbox by listing it among the session's `resources`. Once mounted, the file is there for the agent to read and process, as a read-only copy.

Claude Managed Agents is in beta and uses the `managed-agents-2026-04-01` beta header. One platform departs from this upload-and-mount pattern: on Amazon Bedrock, sessions get their files without the Files API, so check which platform you're on before writing any upload code.